**Q: We're a consultancy, and I'd love to break down Claude Desktop spend by client. Can I attach my own labels to the telemetry we export?**

Yes. Claude Desktop on third-party (3P) gives you two ways to add attributes to the OpenTelemetry data it sends to your collector. The first is the `otlpResourceAttributes` configuration key, where you set the attributes yourself. The second is tags, which you define and your users then fill in.

For your case, tags are the tool to reach for: they are how you see costs by a label of your own, such as a client. Define a tag for the client, have users fill it in, and you can view costs by that label.